**Repeating skill settings on each Messages API request**

Enabling a skill once does not cover later calls, because the requirements apply to each request. One setting gives Claude the means to run the skill, as skills operate through code execution in a container. Another chooses which skills that container offers. In Python:

```python
tools=[{"type": "code_execution_20260521", "name": "code_execution"}]
container={"skills": [{"type": "anthropic", "skill_id": "<id>", "version": "latest"}]}
```

Both go to `client.messages.create(...)`, and a beta header isn't needed. Together these three pieces make a complete Agent Skills request.